**User level or bot level: two ways to authenticate a Zoom Team Chat integration**

An integration with Zoom Team Chat can work at the level of a user or at the level of a bot, and each level commonly has its own auth model. Working as a user means the Team Chat API with User OAuth in its authorization code form, while working as a bot means the Chatbot API with client credentials. This pairing is described by the team-chat skill of the partner-built Zoom plugin in Anthropic's knowledge-work-plugins repository on GitHub.